A design lead at a software firm watches early mock-ups consume more than a day before anyone else can react to them. He is looking for an example of a team that got to a shared draft much sooner.

Anthropic's Claude enterprise solutions page quotes a large North American software company using Claude Managed Agents, part of the Claude Platform infrastructure for shipping production-grade agents. The company said: "We saw 12 hours of prototyping work collapse into about 20 minutes. Then your whole team can jump in and refine it together." Anthropic reported a 97% reduction in prototyping time for this customer, along with 30+ concurrent agent tasks run from a single task board.